**How to attach a Bundle to a Slack channel in Terraform**

Attaching a Bundle to a Slack channel with the Anthropic Terraform provider takes three values in the documented example: the Bundle's `capp_` identifier, the channel's `slch_` identifier and the target type. They go into `bundle_id`, `slack_channel_id` and `type = "slack_channel"`, as this block shows:

```terraform
resource "anthropic_beta_claude_tag_bundle_target" "example_beta_claude_tag_bundle_target" {
  bundle_id        = "capp_011CZkZjLP1cWxj5EtMmdgbq"
  slack_channel_id = "slch_01SvpyRQK3nN6eH9uhRA7n1q"
  type             = "slack_channel"
}
```

The resource type that holds these settings is `anthropic_beta_claude_tag_bundle_target`.